**Pre-launch checklist: serving Claude Mythos 5.2 from several platforms**

Run through these items before a service that calls Claude Mythos 5.2 goes live on more than one platform.

1. **Confirm verification.** The model's status is "Active (verification required)". An organization that has not been verified must first apply to the Anthropic verification program that covers its use case.

2. **Map each platform to its model ID.** Four of the five platforms use the short ID. Amazon Bedrock (bedrock-runtime) alone needs the `global.anthropic.` prefix. A Python lookup table, whose keys are the application's own labels, keeps this straight:

```python
MYTHOS_5_2_IDS = {
    "claude_api": "claude-mythos-5-2",
    "bedrock_runtime": "global.anthropic.claude-mythos-5-2",
    "google_cloud_google_managed": "claude-mythos-5-2",
    "google_cloud_anthropic_managed": "claude-mythos-5-2",
    "microsoft_foundry": "claude-mythos-5-2",
}
```

   The two Google entries correspond to Claude Models on Google Cloud (Google managed) and Claude Models on Google Cloud (Anthropic managed).

3. **Check input and output types.** Claude Mythos 5.2 takes text and images as input and returns text. A feature that sends a screenshot and expects a written description fits. A feature that expects an image back does not.

4. **Set size guards.** The context window holds 1M tokens. A response on the synchronous Messages API can be at most 128K tokens long.

5. **Record the lifecycle dates.** The model was released on November 9, 2026, and Anthropic will retire it no sooner than November 9, 2027. Put the second date in the service's maintenance notes as the earliest point at which retirement could happen.